**I assumed that on reconnect I should download a Managed Agents session's history and only afterwards open the event stream. A reviewer flagged my Go code. Which order is right?**

The reviewer has it right. With Claude Managed Agents in the Anthropic Go SDK, the stream is opened before the history is listed, so that it is already open and buffering while you page through past events:

```go
stream := client.Beta.Sessions.Events.StreamEvents(ctx, session.ID, anthropic.BetaSessionEventStreamParams{})
defer stream.Close()

// Stream is open and buffering. List history next.
history := client.Beta.Sessions.Events.ListAutoPaging(ctx, session.ID, anthropic.BetaSessionEventListParams{})
```

What comes second is *reading* the stream. Collect the IDs from `history` first, then start calling `stream.Next()` and skip any event whose ID you collected. Put `defer stream.Close()` directly after the `StreamEvents` call.